A platform engineer at an insurance software company is scripting two chores for his Claude Enterprise administrators. One job should pull each night's usage figures into an internal report. The other should set a spending ceiling for each new hire. He assumed that one API would handle both.

Claude Enterprise splits these tasks between two APIs. The Analytics API reads usage: it returns the same usage and cost data that the analytics dashboard shows, pulled programmatically, and a Primary Owner generates its key. The Spend Limits API sets per-member caps, the ceilings on how much an individual member can consume. His nightly report therefore calls the Analytics API, and his onboarding job calls the Spend Limits API. A simple test sorts future scripts: looking at what was spent belongs to Analytics, and setting a member's cap belongs to Spend Limits.